A pharmacy-school flashcard app got a truncated answer from Claude last Tuesday, and when the developer went to tell Anthropic about it, her logs held nothing that singled out that one call.

The missing piece is the request ID, which belongs in any report of a request to Anthropic. The Claude API sends it in the `request-id` response header. In the Anthropic Python SDK, most methods, `client.messages.create()` among them, return an object whose `_request_id` property is filled from that header. Logging it next to each generated card gives her something exact to quote next time.

```python
message = client.messages.create(
    max_tokens=1024,
    messages=[{"role": "user", "content": "Write a flashcard on beta blockers."}],
    model="claude-opus-5-6",
)
print(message._request_id)  # for example, req_018EeWyXxfu5pfWkrYcMdjWG
```

The property is read on the top-level object, here `message`. A nested object or a message built from a stream raises `AttributeError` instead.